Every week a few people join or leave a logistics company, and its systems administrator wants an app to create their Zoom users, switch off leavers and keep team groups current. Which permission should the app ask for?

Among Zoom's classic OAuth scopes, the permissions that an app requests, `scim2` fits. The classic scopes reference in the Zoom plugin's oauth skill (`anthropics/knowledge-work-plugins`) describes it as "Call Zoom SCIM2 API" and associates it with eleven APIs.

Six concern users: Create a user, Get a user, List users, Update a user, Deactivate a user and Delete a user. For a leaver, the administrator can therefore choose between deactivating and deleting. Five concern groups: Create a group, Get a group, List groups, Update a group and Delete a group. No deactivate API is listed for groups.